A vendor with USD 2.4M overdue and a USD 1.5M credit ranks at USD 911k in the QuickBooks payables aging summary, according to an example from Anthropic's Small Business plugin. Since credits are already deducted per vendor, the summary cannot be used even to rank vendors. Questions about overdue bills, this week's dues, one vendor's balance or the largest creditor are answered by adding up detail-report rows, with bills grouped by due date and credits shown as credits. The plugin's QuickBooks report traps file states this rule as Trap 6.